**Q: I assumed the header of the S&P Global Sales/BD tear sheet is filled entirely from the company profile file. Is that how it works?**

Not entirely. The company profile query does feed the Company Header, but forward guidance and earnings-per-share (EPS) data come from Query 2, the strategy and earnings query. For that reason the Sales/BD reference in the S&P Global plugin's tear-sheet skill tells Claude to draw on `earnings.txt` when populating the header, and not just on `company-profile.txt`. Both files are written to `/tmp/tear-sheet/` during the research step. A header entry such as "6–8% organic growth" for FY revenue guidance would come from the earnings file.